A new employee who signs up for the Claude Console with a business email address does not necessarily need a personal account. If the company already has a Console organization, the employee may be able to find it during sign-up and either send a join request or be added automatically, as the organization's configuration dictates. The capability behind this is called organization discovery. It works only after an Admin has turned it on, only for organization accounts, and not where single sign-on (SSO) is enabled.